If a broker, sidecar or proxy already mints GCP access tokens, the Anthropic Python SDK can leave `google.auth` untouched and ask that layer for a token on each request to Claude on Google Cloud. Being called every time lets the function handle refresh itself. The async client, `AsyncAnthropicGoogleCloud`, accepts an async function or one returning an awaitable, and moves synchronous ones off the event loop. On `AnthropicGoogleCloud`, the function (below, wrapping your own `my_token_broker`) is passed as `token_provider`:

```python
from anthropic import AnthropicGoogleCloud

client = AnthropicGoogleCloud(
    project="your-gcp-project",
    location="us-central1",
    workspace_id="wrkspc_...",
    token_provider=lambda: my_token_broker.fetch(),  # invoked on every request
)
```